**`OpenTelemetryContentMode` and its `Content` value in C#**

`OpenTelemetryContentMode` comes from the `Anthropic.Core` namespace of the Anthropic C# SDK. Its value `Content` tells the SDK to record content in OpenTelemetry traces of Claude API calls. The value is assigned while the client is being created, nested under `OpenTelemetry`, then `Traces`, then `ContentMode`.

```csharp
using Anthropic;
using Anthropic.Core;

AnthropicClient client = new()
{
    OpenTelemetry = new() { Traces = new() { ContentMode = OpenTelemetryContentMode.Content } },
};
```